Just a few months was all T-Mobile needed to deliver a new way for customers to personalize wireless plans and pick the benefits they value most, according to Anthropic's December 17, 2026 article on the company. Claude helped T-Mobile's engineers work across complex systems during that development. The result launched nationwide on November 5 under the name T-Mix.